**Making an "Engineering" group from the command line**

To add a group called "Engineering" to a Claude Enterprise tenant from a shell, send the JSON body `{"name": "Engineering"}` with three headers: `Content-Type`, `anthropic-version` and `Authorization`. The request reaches the Claude API's Create RBAC Group endpoint, `POST /v1/organizations/rbac_groups`, which only Claude Enterprise organizations can use.

```bash
curl https://api.anthropic.com/v1/organizations/rbac_groups -H 'Content-Type: application/json' -H 'anthropic-version: 2026-10-21' -H "Authorization: Bearer $ANTHROPIC_API_KEY" -d '{"name": "Engineering"}'
```